Every refused request at a cruise line triggers the same alert: "ask for a stronger key." Half the time a new key fixes nothing, and the team that labels Claude projects by ship is tired of guessing.

On Claude Platform, the Admin API for project tags (in beta, header `ce-project-tags-2026-10-09`) returns `403` for two different reasons, and `error.details.error_code` tells them apart.

- **The code is `ip_not_in_allowed_range`.** The request came from an address outside the organization's IP allowlist. The remedy is to send it from an allowed address.
- **There is no error code.** The Admin API key lacks the scope that this request needs, so the key is the thing to check.

The alert should read that field first, allow for it to be absent, and show a network message in one case and a key-scope message in the other.